Two different project numbers are open in Oskar's terminal, and he isn't sure which goes where. His board-game rules assistant calls Claude from one Google Cloud project, its bucket lives in a second, and he made no encryption key.

The data controls API for Enterprise Frontier Safeguards (EFS, in beta) has a place for each number. In the Python SDK, the first argument identifies the project that calls Claude. Each region under `storage` gets its bucket's name and project number from Terraform's output:

```python
import anthropic

client = anthropic.Anthropic()

controls = client.beta.organization.providers.google.projects.data_controls.update(
    "123456789012",
    storage={
        "type": "enabled",
        "buckets": {
            "us": {
                "project_number": "BUCKET_PROJECT_NUMBER",
                "bucket_name": "YOUR_BUCKET_US",
            },
        },
    },
)
```

With no key, Oskar omits `cmek` (the customer-managed encryption key settings) altogether. A platform that registered one adds `cmek={"type": "enabled", "external_key_ids": {"us": "ekey_..."}}`. The call needs an `ant` CLI admin token.